# Briefing: What to settle before debugging a Zoom Probe SDK integration

The partner-built Zoom plugin in Anthropic's knowledge-work-plugins GitHub repository is a Claude plugin for planning, building and debugging Zoom integrations. It includes a short checklist called the Probe SDK 5-Minute Preflight Runbook, stored at `skills/probe-sdk/RUNBOOK.md`. The checklist is meant to be run before deep debugging starts. It calls itself a recommended operational convention and not a required skill file. The entrypoint of the skill is `SKILL.md`.

**Scope comes first.** Step one is to confirm the integration surface, which means answering three questions:

- Is this a web diagnostics use case, as opposed to the meeting/session join runtime?
- Does the integration need only device checks, only network checks, or full diagnostics?
- Will the renderer target be `video-tag` or a canvas-based renderer?

**Inputs come second.** The runbook states that core Probe SDK diagnostics require no Zoom Marketplace credentials. Two other inputs depend on the kind of check being run:

- Explicit audio input/output diagnostics and camera diagnostics require device IDs.
- Comprehensive network diagnostics call for verifying the strategy for the optional JS/WASM URL override.

The scope answer indicates which of these inputs deserves attention. A team running explicit microphone, speaker and camera checks needs its device IDs in hand. A team running comprehensive network diagnostics should verify how it handles the URL override, which remains optional.